A meeting-notes product guesses transcript size by dividing the character count by a constant. Its developer has two more items open: live recaps should draw on the Priority Tier capacity the company holds, and a large client would rather pay for Claude usage from its own account.

Token counting on Claude Platform replaces the guess. It counts the tokens in a message before the message is sent to Claude, so the app knows a transcript's size ahead of the request.

Service tiers cover the live recaps by letting a request use the organization's Priority Tier capacity.

Linked billing, a Messages API feature, answers the client. It lets a product's customers pay for the Claude usage in that product through their own Claude organization, so this client's meeting summaries would be paid for through the client's organization.